**Getting text out of a scanned PDF**

For a scanned PDF with text extraction issues, Anthropic's PDF skill falls back to optical character recognition (OCR). Two libraries split the job: pdf2image converts the document's pages to images, and pytesseract reads the text from each image, with every result appended to one string.

```python
# Fallback to OCR for scanned PDFs
import pytesseract
from pdf2image import convert_from_path

def extract_text_with_ocr(pdf_path):
    images = convert_from_path(pdf_path)
    text = ""
    for i, image in enumerate(images):
        text += pytesseract.image_to_string(image)
    return text
```

This routine, named `extract_text_with_ocr`, appears in `skills/pdf/REFERENCE.md` of the anthropics/skills GitHub repository.